The advisor strategy, which adds a second Claude model as an advisor, saved nothing in Anthropic's tests. On a coding benchmark it cost about 2.1 times the model alone and added about 1.4 calls per attempt, for a small gain that may be chance. On chart reading it produced a loss. Fast mode on Claude Platform is not a saving either: it bills at twice the standard token prices and delivers up to 2.5x higher output tokens per second, with no quality cost.